**Our backend dev wants to trigger logic when a Claude thinking title contains a keyword like "Outlining". I have doubts. Who's right?**

Your doubts are justified: don't parse titles. A thinking title is a status line that Claude streams during reasoning, through the Messages API beta `thinking-display-titles-2026-12-01`, and three things about titles can change:

- **Wording:** a keyword seen today may not appear next time.
- **Number:** a thinking block can have several titles or none.
- **Language:** an English keyword match can miss.

Code that branches on a word in the title, or counts titles to infer a step, depends on exactly those properties. Treat each title as display text: show the latest one to the user and keep application logic independent of it.